**Does the old prompt-style completions code survive `anthropic` 1.x?**

*I inherited a Python script that builds prompts with `HUMAN_PROMPT` and `AI_PROMPT`. I figured it was deprecated but would keep running on the 1.x SDK. Right?*

No. Those constants belong to the Text Completions API, which is removed in `anthropic` Python SDK 1.x. Code that depends on it must be edited during the upgrade from 0.x.

Four strings identify such code: `completions.create`, `HUMAN_PROMPT`, `AI_PROMPT` and `max_tokens_to_sample`. Search for all four, because one file may show only some of them. Include tests, README snippets and notebooks. In an `.ipynb` file the matches sit inside the JSON cell sources, so edit those strings and keep the JSON valid. Confirm that each hit really involves the Anthropic SDK before changing it.